**Is the "Sign out everywhere" action in claude.ai weaker than the API version? Also, I'm an owner, so can I run it on myself?**

The two do the same job. **Sign out everywhere**, on the Members page of claude.ai organization settings (https://claude.ai/admin-settings), ends the same sessions, trusted devices and OAuth tokens as the Admin API's beta `POST /v1/organizations/users/{user_id}/sign_out`, and it removes the same push-notification registrations. An owner of a Claude Enterprise organization can use it when no Enterprise Admin API key has been created yet.

Your own account is the exception: an owner can't apply the action to themselves. To sign out your own sessions, go to your account settings in claude.ai.